**`completed`, `accepted_risk`, `control_failed`: their counterparts in results**

These are `status` values on attestation activities in the Compliance API's Activity Feed. While the attestation is in effect, they relate to `status` in the Security posture endpoint's response as follows:

| Activity `status` | Response `status` |
| --- | --- |
| `completed` | `attested_completed` |
| `accepted_risk` | `attested_accepted_risk` or `failed_check_accepted_risk` |
| `control_failed` | no pairing |

The daily Security posture check relies on these pairs when testing whether an activity and an entry agree.